`docs/solutions.md`, titled "Solutions & Use Cases", is a guide in the GitHub repository anthropics/claude-code-action. That repository holds Claude Code Action, a general-purpose Claude Code action for GitHub pull requests (PRs) and issues that can answer questions and implement code changes. The guide offers complete, ready-to-use solutions for common automation scenarios, and each solution comes with three things: working examples, configuration details and expected outcomes.